**Q: I export the same environment variables before every Claude Code launch and it's getting old. Can Claude Code set them, including for the processes it starts?**

Yes, with the `env` setting. It sets environment variables for every Claude Code session and for that session's subprocesses, so the processes the session starts get them too.

`env` has the scope `Any file`. You can put it in your user settings at `~/.claude/settings.json`, in a project's `.claude/settings.json`, in `.claude/settings.local.json`, or, for an organization, in the managed settings it deploys.